**root-cause-capa: the redaction is delivered as a diff**

The root-cause-capa skill in Anthropic's Claude for Manufacturing plugin tells Claude to produce the redaction of an 8D problem-solving report as a reviewable diff, not a filtered output. Every change is shown side by side with its reason, in a table whose columns are Location, Internal, Customer version and Why. The skill forbids a silent filter, because a redaction that happens invisibly is one nobody has checked, and the document is going to a customer under a contractual format.